# Questions about the limits of Contract Reasoning's protections

Contract Reasoning is the contracts skill in Anthropic's Claude for Healthcare plugin. Its engine is a local documents server, and its reader agents rescue documents that the main extraction sweep can't finish. Several of its protections come with a stated limit.

**Is it fully offline?**
The server itself makes no outbound network connections, and it shells out to two local extractors, `lit` (liteparse) and `pdftotext`. One step does use the network: the first time liteparse runs OCR, it downloads the ~15 MB tesseract file `eng.traineddata` from a CDN and caches it. An airgapped host needs that file pre-staged, while `--no-ocr` extraction is network-free.

**Can the MCP reader agent delete data or open a directory?**
No. `documents-reader-mcp` has an allowlist of exactly five engine tools: `find`, `coverage`, `doc_search`, `doc_text` and `shard_prompt`, and only the first two write. `sql`, `write`, `drop` and the two directory-accepting tools are absent, although a wildcard used to grant them all.

**When does that allowlist stop applying?**
It holds only when the plugin's own reader agents are the ones spawned. A general agent would carry none of the restrictions, so the sweep instructions refuse that substitution if the readers are missing.

**Does the CLI reader give the same protection?**
It does not, and the skill's README admits as much. `documents-reader-cli` runs with `Bash(node:*)`, which refuses `curl` or `rm` from a poisoned contract, and without ToolSearch, so it can't go looking for another server. Since `node -e` can run anything, an injection becomes more expensive but is not contained. The MCP path is the one to prefer when you have it.